What counts is the content of `messages`, not whether anything is still in progress. Once a conversation on the Claude Messages API includes a tool result with `status: "running"`, or a result delivered later for such a call, a request carrying those messages needs one particular tool declared. A follow-up question asked long after the last test run finished is no exception. The tool is the async tools wait tool, supported on Claude Opus 4.8 and newer models:

```json
{ "type": "wait_20261101", "name": "wait", "max_wait_seconds": 600 }
```